**Q: I want my Claude Managed Agents session to name a specific agent version, not only the ID. I went looking for `BetaManagedAgentsAgentParams` in the Java `agents` package and it isn't there. What am I missing?**

You have the right class but the wrong package. Despite its name, `BetaManagedAgentsAgentParams` lives in `com.anthropic.models.beta.sessions`, next to `SessionCreateParams`, and not in `com.anthropic.models.beta.agents`. Its builder takes both the ID and the version:

```java
import com.anthropic.models.beta.sessions.BetaManagedAgentsAgentParams;
import com.anthropic.models.beta.sessions.SessionCreateParams;

var session = client.beta().sessions().create(SessionCreateParams.builder()
    .agent(BetaManagedAgentsAgentParams.builder()
        .id(agent.id())
        .version(agent.version())
        .build())
    .environmentId(environment.id())
    .build());
```

`agent` is the object returned by `client.beta().agents().create(...)`. Versions exist because an update that changes an agent creates a new one, and each version is immutable. The session builder also accepts the shorter `.agent(agent.id())` when you pass the ID alone.